**Piping input into an interactive Claude Code session**

*An older tip I saved says to pipe text into Claude Code and then continue chatting interactively. Should I build my workflow around that?*

No, because that pattern was deprecated. Claude Code 1.0.113, released September 13, 2025, deprecated piped input in interactive mode. The tip you saved likely dates from before that release. Note the scope: the deprecation named the combination of piped input and interactive mode, which is exactly what the tip describes. If you have scripts or aliases that pipe content into an interactive Claude Code session, they depend on behavior that has been marked deprecated since 1.0.113.